After a trade show, a robotics manufacturer wants Claude to stop using the demo team's repositories and plugins in the event's Slack channel. The developer handling it writes Python and already holds two IDs.

In the Claude Tag API (beta, Claude Enterprise organizations only), those repositories and plugins come in a Bundle, and the link between the Bundle and the channel is a Bundle target. Deleting the target detaches the Bundle:

```python
client = anthropic.Anthropic()

deleted_target = client.beta.organization.claude_tag.bundles.targets.delete(
    "btgt_011CZkZpBv9yQd6wKhAr8MnU1CZkZwPd5fSj8tMxUr3ZcH",
    bundle_id="capp_011CZkZjLP1cWxj5EtMmdgbq",
)

print(deleted_target.bundle_target_id)
```

The target's `btgt_` ID is the positional argument, and the Bundle's `capp_` ID goes in the `bundle_id` keyword. The Enterprise Admin API key in `ANTHROPIC_API_KEY` needs `write:claude_tag`. This call removes one attachment only, so access through another attachment, such as the workspace's, continues. Running sessions might also keep the plugins and instructions.